Fewer false positives and broader coverage pull in opposite directions in a Claude Code review of your branch, and you choose between them when you type the command. For a report limited to the findings the review is most confident in, run `/code-review low`. For wider coverage, pick a level in the range from `medium` through `max`, for example `/code-review high`. The argument that controls this trade-off is the effort level.